Visitors using a museum-guide chat pocket their phones to look at a gallery. To hold the conversation ready, the developer sends the identical prompt again, this time asking for hour-long storage, and assumes the stored copy has been upgraded.

It has not. With prompt caching on the Claude API, entries written at the 5-minute duration are not extended to an hour by an unchanged request marked with the 1-hour duration. Anthropic tested this on October 21, 2026, on Claude Fable 5.1, Claude Opus 5.5, Claude Sonnet 5.5 and Claude Haiku 5.5. The 1-hour request that added nothing read the 5-minute entries in 31 of 31 trials, so it looked successful. Eight minutes later, the same request read nothing (12 of 12). For visitors who regularly step away, the guide should cache the conversation at 1 hour from its first request.